Three TPS (transactions per second) is the ceiling for any action not given its own figure in the rate table of Anthropic's claude-tag-plugins redshift-api skill. Four actions get more room: checking status with `DescribeStatement` allows 100, submitting SQL with `ExecuteStatement` allows 30, and both `GetStatementResult` and `BatchExecuteStatement` allow 20. None of these numbers can be adjusted. They are the API rate quotas of the Amazon Redshift Data API.